**How skill updates are delivered**

A Claude Code skill reaches engineers in its new version by a route that depends on where it lives. A repo skill, stored at `.claude/skills/<name>/`, updates when engineers pull the repo. A skill distributed through a plugin needs two things: you release a new version, and an admin turns on auto-update. Auto-update is off by default for a marketplace you host.